Generating data keys and decrypting with the KMS key of a customer's Enterprise Frontier Safeguards (EFS) bucket on Claude Platform is allowed to the verify, transcripts and review roles only by way of Amazon S3. Their grants for `kms:Decrypt` and `kms:GenerateDataKey` do not cover calls that bypass S3. Each role's `EncryptAndDecryptThroughS3` statement in the CloudFormation template requires the value `s3.${AWS::Region}.${AWS::URLSuffix}`, and the condition key that must equal it is `kms:ViaService`.